**Your sandboxes, Anthropic's transcript storage**

Picture a team that hosts the sandboxes for its agents but runs no Managed Agents server and no database for one. Anthropic operates the rest of the service for that team, so each session's history, its transcript, is stored by Anthropic until the team deletes it. Those transcripts fall outside legacy zero data retention (Legacy ZDR). This team is using self-hosted sandboxes. To store transcripts itself, it would need the other offering, self-hosted Claude Managed Agents, in which the customer also runs the server and database.